"Make a good report on our stock" is the only success test that a pet-supply wholesaler's developer has written for her pricing agent, and it gives a grader nothing definite to check.

In Claude Managed Agents, an outcome is a kickoff in which the harness grades a deliverable against a rubric and iterates on it. The rubric's criteria should be explicit and independently gradeable, so that each can be judged by itself. "A good report" fails that test, whereas "a CSV with a numeric `price` column per SKU" passes. Her starter rubric could read:

- The deliverable is a CSV file.
- Each SKU has a numeric `price` column value.
- No SKU appears twice.

Every line names something that can be verified in the file. She treats this first version as a starter and tunes it.